**How `anthropic_beta_agent` nests an MCP toolset**

`anthropic_beta_agent` is the Terraform provider's resource for an agent in Claude Managed Agents (beta). Its `tools` argument expresses a Model Context Protocol (MCP) toolset as a nested object:

```hcl
tools = [
  {
    mcp_toolset = {
      mcp_server_name = "github"
      default_config  = { enabled = false }
      configs = [
        { name = "list_issues", enabled = true },
      ]
    }
  },
]
```

The key `mcp_toolset` takes the place of JSON's `"type": "mcp_toolset"`. Here the `github` server's tools are off by default and `list_issues` is enabled.